To cut repetition, an engineer at a drone-photography studio wrote one Python helper that forwards `role=` to every call that grants access in the company's Anthropic organization. It suits invites, yet the service account and workspace calls expect something else.

The Claude Platform Admin API names its role parameter by resource, under `client.beta.organization`:

| Call | Role argument |
| --- | --- |
| `users.update`, `invites.create` | `role="developer"` |
| `service_accounts.create` | `organization_role="developer"` |
| `workspaces.members.add`, `service_accounts.workspaces.add` | `workspace_role="workspace_developer"` |

The value changes along with the name: workspace calls take `"workspace_developer"`, while the organization-level calls take `"developer"`. His helper therefore needs a separate keyword for each group of calls. The credential also varies, because the service account calls require an `org:admin` OAuth token and reject API keys.